**When a new version lands while Claude Desktop is open**

An IT team that pushes new Claude Desktop versions with its own tools can't always catch the app closed. In a third-party (3P) deployment with automatic updates stopped through `disableAutoUpdates`, the running app notices that the device holds a newer version and offers the person a way to move to it. A Linux app makes the offer once `apt` has installed the newer version, and a Windows app makes it for `.msix` installs. The offer is the **Relaunch to update** item in the sidebar, and clicking it switches the person to the newer version.